An identity provider whose issuer URL is not publicly reachable over HTTPS cannot use plain OIDC discovery for Claude API workload identity federation. Public HTTPS access is required when `jwks.type` is `discovery` and `discovery_base` is unset, so that Anthropic can fetch the discovery document. Two modes treat the URL purely as a value compared with the JWT's `iss` claim and do not fetch it: `explicit_url` and `inline`, chosen through the `jwks` parameter of the beta `POST /v1/organizations/federation_issuers` endpoint.